A chat-ops bot at a solar-installation quoting company picks up whatever key value a client posts and passes it to the `ant` CLI for registration.

That path can leak a file. The `ant` CLI treats a value like `@.env` as a file name and sends the contents of that file. When registering a customer's key for Enterprise Frontier Safeguards (EFS), in beta on Claude Platform, through the Admin API, accept a value only if it consists of letters, digits, `:`, `/`, `.`, `-` and `_`. A Python check before the call:

```python
import re

def is_allowed(value: str) -> bool:
    return re.fullmatch(r"[A-Za-z0-9:/._-]+", value) is not None
```

Apply it to every key value the client returns. Confirming that the cloud account behind the key is the client's remains a separate step.